Every wording tweak for a car-wash loyalty app's text messages means opening an editor, changing a script and running it again. Its developer would rather ask Claude straight from the terminal.

The `ant` CLI, Claude Platform's command-line tool, has a command for that: `ant messages create` calls the Messages API. The model goes in `--model`, the token number in `--max-tokens` and the message in `--message`. Inside the message, the keys `role` and `content` and the role value `user` can be written without quotes:

```bash
ant messages create \
  --model claude-opus-5-6 \
  --max-tokens 1000 \
  --message '{
    role: user,
    content: "Write a short text telling a customer their tenth wash is free."
  }'
```

The CLI prints the JSON response, with the answer in the `content` array. It picks up credentials by itself, from `ANTHROPIC_API_KEY` if that variable is set and otherwise from an `ant auth login` sign-in.